`members.list`, reached through `client.beta.organization.rbac_groups` in the Anthropic Python SDK, returns a Claude Enterprise group's membership as something you can loop over. Pass the group's `rbac_group_`-prefixed ID first and a `limit` as a keyword. Every item exposes `user_id` and `email`. The Enterprise Admin API key must be able to read groups, which the `read:rbac_groups` scope grants.

```python
client = anthropic.Anthropic()

members = client.beta.organization.rbac_groups.members.list(
    "rbac_group_01UvWxYzAbCdEfGhIjKlMn", limit=100
)

for member in members:
    print(member.user_id, member.email)
```